**Troubleshooting: a streamed compaction response shows no deltas and zero tokens**

*Applies to:* on-demand compaction, the beta Claude API feature (header `compact-2026-09-04`) in which a request containing `"compaction": {"type": "summarize"}` returns a conversation summary.

**Symptom: my stream handler collects an empty summary.**
Handlers that build output only from `content_block_delta` events get nothing, because this response sends none. The `compaction` block is delivered in one piece. A single `content_block_start` event holds the complete block, and `content_block_stop` follows. Read the summary and its signature from the start event.

**Symptom: extra events appear around the block.**
`ping` events may show up ahead of those two events or in between them. A parser should not assume that the stop event comes immediately after the start event.

**Symptom: Claude did not answer the last user message.**
This is expected. The call summarizes every message it was given, once, and returns the block alone, without a reply and without thinking. The stop reason `"compaction"` identifies such a response.

**Symptom: my usage log records 0 tokens.**
Look one level deeper. In this example response from `claude-opus-5-6`, both top-level counters are 0 and the summarization tokens are listed under `usage.iterations`:

```json
"usage": {
  "input_tokens": 0,
  "output_tokens": 0,
  "iterations": [{ "type": "compaction", "input_tokens": 144, "output_tokens": 276 }]
}
```

A logger that reads only `usage.input_tokens` and `usage.output_tokens` misses the 144 input and 276 output tokens on the entry whose `type` is `"compaction"`.